**We call Claude through `/v1/chat/completions` with linked billing. I've been comparing `error.code` to `linked_organization_spend_limit_reached` and it never matches. Bug?**

That's expected. In the linked billing beta, `/v1/chat/completions` doesn't send the linked billing error code at all. On that endpoint, `error.type` is `invalid_request_error`, and `error.code` holds the error type, for example `billing_error`. The request ID is in the `x-request-id` header.

Match on the HTTP status plus `error.code`. This loses detail: the two `402` errors look alike there, and the `403` errors do too, so you have to check every cause that fits the status you received. Codes such as `linked_organization_spend_limit_reached` appear on `/v1/messages`, in `error.details.error_code`.